Asked which unapproved AI tools staff are using, a legal team's analyst realizes she has no idea where to look. Colleagues are unlikely to remember every tool.

The cold-start interview in the ai-governance-legal plugin, part of Anthropic's claude-for-legal repository, suggests two places to find shadow AI, meaning AI in use beyond the approved tools. For consumer AI that employees adopted informally, it says to check with IT for SaaS spend, browser extension usage and DLP alerts. For AI inside purchased software, such as a CRM with a scoring feature, it says to ask vendors directly: "Does your product use AI or machine learning for any feature we've enabled?" Anything these checks surface is added to the plugin's use case registry for triage.